**Bugs in the SSM parameter instructions from JSON braces**

Bugs in the SSM parameter instructions have come from the escaping of JSON braces within Python f-strings. The rule for avoiding them is to double each brace, so that an opening brace is typed `{{` and a closing one `}}`. It applies when editing `bedrock_entrypoint.py`, according to the CLAUDE.md of `riv2025-long-horizon-coding-agent-demo`, a repository that Anthropic built for the AWS re:Invent 2025 demo and no longer maintains.